**Reading a response property that has no type**

A value that the maintainer of a chess-lesson recap tool wants is present in a Claude API response, but the Python library doesn't document it and his editor won't suggest it. He is considering forking the library to add the attribute to its response class.

No fork is needed. Responses in the Anthropic Python SDK are Pydantic models, and undocumented response properties remain available on them as extra fields. He can read one by attribute, or get all of them as a dict from `model_extra`:

```python
from anthropic import Anthropic

client = Anthropic()

response = client.messages.create(
    model="claude-opus-5-6",
    max_tokens=1024,
    messages=[{"role": "user", "content": "Recap a lesson on rook endgames."}],
)

print(response.model_extra)   # all extra fields as a dict
print(response.unknown_prop)  # one extra field
```

In this example `unknown_prop` stands for the real name of the property he found.